**Resource resolution versus sandbox provisioning in Claude Managed Agents**

Session creation, done with `sessions.create()`, covers resource resolution in Claude Managed Agents but not sandbox provisioning. Resolving resources is what brings a bad mount to light before tokens are spent. The sandbox is the per-session container where the agent's tools execute in a `cloud` environment, and creating the session does not by itself provision it.